`cleanupPeriodDays` acts as the age threshold for the automatic removal of leftover worktrees in Claude Code. It applies to worktrees (separate checkouts of a repository) that subagents and background sessions leave behind. Such a worktree can be removed automatically once two conditions both hold: it is older than `cleanupPeriodDays`, and it holds no work.